**Three out of three, ready to launch?**

Lucia manages a product that uses Claude to write AWS snippets. Her developer reports that the prompt handled all three sample requests well and asks to sign off for release. Lucia is unsure whether three is enough.

The Claude Academy course "Claude with Amazon Bedrock" draws the line clearly. Three test cases, meaning input examples combined with the prompt and sent to Claude, work for initial development of a prompt evaluation. Production evaluation needs significantly more examples, with greater variety.

Before signing off, Lucia should ask for a larger and more varied evaluation dataset. The team can write more cases by hand or generate them with Claude. The course's generation prompt states the count in two places, "Generate 3 AWS-related tasks" and "Please generate 3 objects.", so those are the lines to change.